Letter case and a trailing slash make no difference when Claude Managed Agents matches a vault credential to an agent's MCP server, but a changed path, subdomain or non-default port does. The launch-your-agent skill's example of a mismatch is `…/sse` against `…/mcp`. When vault MCP authentication fails, the skill's troubleshooting list blames two values that point at different servers: the agent's `mcp_servers[].url` and the credential's `mcp_server_url`.